A wealth adviser receives an email from a prospective client listing six bonds by their security codes, with no amounts and no date. He wonders whether that is enough to run a review or whether he must write back first.

It is enough for the `/review-fi-portfolio` command in the LSEG Financial Analytics Plugin, a partner-built plugin in Anthropic's anthropics/financial-services repository. The only required input is the bond identifiers, given as comma-separated ISINs, CUSIPs or RICs, which are three kinds of security identifier. The other three inputs are optional:

- Position sizes or weights: equal weight is assumed if none are given.
- A specific scenario, such as "+100bp": the default is the standard grid.
- A valuation date: the default is today.

With identifiers alone, his report treats the six bonds as equally weighted and values them as of today.